**Two questions before deferring a fermentation forecast**

A brewery's production agent has a `simulate_fermentation` tool that takes six minutes, and the chat goes quiet during every run. Ingrid would like to reply "working on it" at once and hand over the forecast afterward.

Async tools on the Claude API allow that on a model that supports them: the application answers the call with a running result (`"status": "running"`) and sends the outcome later. To see whether a call qualifies, Ingrid looks at its tool. It has to be a custom tool, and it has to be defined in the request's `tools`. Her simulator passes the first test because she wrote its definition herself. It passes the second only while she keeps sending that definition, since a call whose tool the request no longer defines can't be async.

The definition stays in every later request of the conversation, even after the call ends. Otherwise the request returns a 400 error.